**Cloud environments: one isolated Linux container per session**

A cloud environment in Claude Managed Agents (beta) gives each session its own isolated Linux container. That container is the sandbox where `bash` and the file tools run, limited by environment networking, the tool set, and permission policies. Filesystem state is not shared between sessions. The exception to keep in mind is a memory store: sessions that attach the same one share it.